ZDR for Claude Code on Claude Enterprise takes effect for an organization only after Anthropic has enabled it there. It supplies zero data retention (ZDR) for Claude Code used through Claude Enterprise and is separate from the Legacy ZDR arrangement for the Claude API, which covers Claude Code on a Commercial organization's pay-as-you-go API keys. Some features are disabled under the Enterprise offering, and productivity data may be retained when metrics logging is enabled.